A learner who wants a Claude Academy course off their enrolled list, but might return to it someday, can leave without losing anything. Progress survives the exit, so enrolling a second time picks up at the same place instead of starting over. The way to do this on Anthropic's learning site is to open the course page and choose "Withdraw from course".